The Preserved thinking page, published by Anthropic, becomes required reading whenever a Claude API cost-optimization plan contains a lever that edits conversation history, `system`, or `tools`. It is the authority on which history edits are valid. The client-side prune recipes in Anthropic's cost guide and cost cookbook do not account for preserved thinking, so a plan built on them still has to be checked against this page.